**Q: Starting score for a Claude hill-climb: is the train split enough, maybe with my first quick fix already applied?**

No on both counts. Hill-climbing means improving a Claude-powered app in rounds against a fixed eval, and its baseline is a run of the *unmodified* app across the **full** eval set, train and test cases alike. Run it at the rep count you chose, meaning the number of times each prompt is repeated. Record the result in two places: the `baseline/` directory and `_state.json`. Keep your quick fix for a later round, where it can be measured against this starting point. The result that matters at the end is the test-set delta versus the baseline.